**Q: Our MCP servers sit inside a private network that isn't reachable from the internet. Does the Anthropic Terraform provider have anything that lets Anthropic connect to them?**

Yes. The `anthropic_beta_tunnel` resource in the Anthropic Terraform provider, which is in public beta, manages an MCP tunnel. An MCP tunnel is the mechanism that lets Anthropic reach MCP servers running inside a private network, and this resource lets you define one in Terraform configuration. Before you build on it, check whether your organization has access: tunnels work only for organizations that Anthropic has enabled. A tunnel also refuses MCP traffic until you give it a certificate, which is the separate `anthropic_beta_tunnel_certificate` resource.